To get from startup to a meeting shown in an app's own window, a Windows program on the Zoom Meeting SDK passes through seven stages. It calls `InitSDK` with `ENABLE_CUSTOMIZED_UI_FLAG`, authenticates through `AuthSDK` using a JWT, and calls `JoinMeeting`. During connection it sets up its window, the Custom UI manager and the video container. After entering the meeting it makes video elements and subscribes to participants, then serves window events and SDK callbacks in a message loop. Teardown of everything happens at meeting end. This sequence is the flow of the "Custom UI Video Rendering" example in the partner-built Zoom plugin from Anthropic's knowledge-work-plugins repository.